**I've always pasted tables straight into the prompt and asked Claude to add things up. A colleague says that's the wrong pattern now. What's the right one?**

When Claude has to compute over a table, keep the data out of the prompt. Upload the file with the Files API, then let the model query it with code execution, so that sums, counts and groupings come from code run against the file.

Pasted data is input on every request that includes it. In Anthropic's test without prompt caching, a 1,862-row CSV came to about 91,000 input tokens per request, and Claude Sonnet 5 answered fewer questions correctly that way than with the uploaded file, at a much higher cost.